Nine wins out of fourteen looked lopsided to a skeptical staff engineer, who wondered whether the written rules had earned them. The run1-toml difference report in Anthropic's code-migration-kit-with-claude-code repository addressed that doubt. It had compared a rulebook-guided TypeScript port of toml 0.10.2's `encoder.py` (Translation A) with an independent scratch port (Translation B).

The report judged the rulebook's wins real and called rows 5, 7 and 10 decisive and evidence-backed. It also qualified them. Four of the nine rested on the general posture of rulebook section S0, "translating, not improving", with no specific written rule behind them. Both rows where B's independent answer won (float formatting and the `isTable` test) and the one row where both ports were wrong (strings starting with a control character) fell on questions the rulebook never answered.